An analyst at a travel company is asked by her director for an exact account of which ads led to each booking. She knows that a customer may see an ad on a phone and later book on a laptop, and she doubts the path can be fully traced. The performance-report skill in Anthropic's Marketing plugin backs her doubt. It states that attribution data, the record of which marketing touchpoints get credit for a conversion, is always incomplete because of cross-device and cross-channel tracking gaps. The skill's guidance is to use attribution directionally, not as absolute truth, since no model is perfect. It also holds that any model is better than none, so the analyst can still report her figures while telling the director that they have gaps.